**Q: I just sent my first POST to create a credential in a vault. What should come back if it worked?**

A successful call to Create a Credential (`POST /v1/vaults/{vault_id}/credentials`), part of the Claude API's Managed Agents beta, returns HTTP 200 with a JSON object describing the stored credential. For a static bearer credential (a fixed token for an MCP server), the object has nine fields: `id`, `archived_at`, `auth`, `created_at`, `metadata`, `type`, `updated_at`, `vault_id` and `display_name`.

```json
{
  "id": "vcrd_011CZkZEMt8gZan2iYPQfSkw",
  "archived_at": null,
  "auth": {
    "mcp_server_url": "https://example-server.modelcontextprotocol.io/sse",
    "type": "static_bearer"
  },
  "created_at": "2026-03-15T10:00:00Z",
  "metadata": {
    "environment": "production"
  },
  "type": "vault_credential",
  "updated_at": "2026-03-15T10:00:00Z",
  "vault_id": "vlt_011CZkZDLs7fYzm1hXNPeRjv",
  "display_name": "Example credential"
}
```

Sensitive fields such as the token are never included.